**My Claude image token estimate comes out too low**

*I multiply width by height and divide by 784. For a 1075×1520 scan that gives about 2,084. Correct?*

Close, but the rounding happens per dimension, before you multiply. Claude's visual token cost is `⌈width / 28⌉ × ⌈height / 28⌉`, so a partial 28 px patch along an edge counts as a whole one. Your scan, the size of an A4 page at 130 DPI, needs 39 columns (1075 / 28 rounded up) and 55 rows (1520 / 28 rounded up), which makes 2,145 tokens. In Python:

```python
import math


def count_image_tokens(width: int, height: int) -> int:
    return math.ceil(width / 28) * math.ceil(height / 28)


print(count_image_tokens(1075, 1520))  # 2145
```

Compare the result with the model's budget: 1,568 tokens on the standard resolution tier or 4,784 on the high-resolution tier.